**We're cleaning things up and one of our service accounts shouldn't be a member of a certain workspace any more. What's the Claude API call for that, and what credentials do I need?**

The call you want is Delete Service Account Workspace Member, in the Claude API's beta organization API. Send a DELETE request with both the workspace ID and the service account ID in the path:

```
DELETE /v1/organizations/workspaces/{workspace_id}/service_accounts/{service_account_id}
```

As for credentials, the endpoint requires an OAuth access token with the `org:admin` scope. Running `ant auth login --scope org:admin` provides one, and so does a workload identity federation rule. An Admin API key won't work, because this endpoint does not accept that kind of key.